Troubleshooting an agent listing in the Claude API's `ant` CLI takes one extra word on the command line. Start from the ordinary command, `ant beta:agents list`, where the `beta:` prefix marks agents as a beta resource. Insert the global debugging flag directly after `ant`, in front of the resource and the action. The request and response then print to stderr, API keys redacted, and the finished command reads:

```bash
ant --debug beta:agents list
```